Handwritten tool-use code for Claude has to deal with each tool call, each tool result, and the management of the conversation around them. A developer who prefers not to maintain that code can leave the agentic loop, the wrapping of errors, and type safety to the SDK. Anthropic's Python, TypeScript, C#, Go, Java, PHP, and Ruby SDKs provide this through a beta feature named the tool runner.